**Decision guide: should your team move to multiplayer AI?**

Multiplayer AI, as Claude Academy's course "Building effective human-agent teams" uses the term, is a way of working in which a team's humans and AI agents operate side by side in a shared space with shared context. The alternative is single-player AI, where each person uses AI alone. These questions help a team lead weigh the move.

| Ask yourself | Why it matters |
|---|---|
| Is the team growing quickly? | Single-player use can leave context siloed with individuals. The impact of that siloed context on agent performance can be greater the faster the team grows. |
| Should AI work accumulate for the whole team? | In multiplayer AI, what is visible in the shared space turns, over time, into knowledge the team can build on. |
| Do people and agents need to pull in one direction? | That shared knowledge allows humans and agents to work proactively in service of a common goal. |
| Do you want agents that are more proactive? | Working with humans in a shared space makes it possible for agents to be more proactive, and more personalized too. |

Each "yes" points toward multiplayer AI. Single-player AI does bring a real benefit, because it makes an individual faster. The decision turns on whether that individual speed is enough, or whether the team also needs its people and agents working from the same context. The course suggests a question to test this: where has single-player AI made you faster in a way the rest of your team never sees?